**Windows shop here. We set Claude Code's retention period under `HKCU`. Does that carry on working after we deploy the file that requires our org sign-in?**

No. As soon as a Windows computer has managed settings, Claude Code ignores `HKCU`. The small managed settings file that requires the Enterprise Admin Console organization sign-in counts, so the retention period you stored under `HKCU` stops applying when that file lands. To keep it, add the period to the same file under the key `cleanupPeriodDays`, next to `forceLoginOrgUUID` and the other keys you're deploying.